Two AWS platform names for Claude look almost the same, differing only by a suffix in parentheses, and a third drops the word Bedrock altogether. They are three distinct entries, yet each one supports the Messages API, Claude's direct prompting interface, for all models. The near-identical pair is Amazon Bedrock and Amazon Bedrock (bedrock-runtime). The third entry is Claude Platform on AWS.